The maintainer of an open-source charting library sees an odd result. His agent read the code, edited it and committed, yet `git push` failed. A colleague pointed the same setup at a private repository; the session was created, but the code never arrived.

Both symptoms come from leaving out `authorization_token` on the `github_repository` resource in Claude Managed Agents (beta). The field is optional, and what happens without it depends on the repository:

- A public repository clones, and the agent can commit in its clone, but `git push` fails.
- A private repository fails to clone, and the failure comes after the session is created.

Successful session creation therefore does not prove that a private clone worked. The fix in both cases is adding a GitHub token to the resource, such as `"authorization_token": "ghp_your_github_token"`. A task that only reads a public repository can go without one.